**Q: We'd love an AI helper inside Zoom Team Chat that answers in plain language. Does Zoom have an example that uses Claude?**

Zoom has one: zoom-chatbot-claude-sample, at github.com/zoom/zoom-chatbot-claude-sample. It is an AI-powered Team Chat chatbot, written in Node.js, that uses Anthropic's Claude to produce natural language responses. The samples reference in the Zoom plugin for Claude lists four key features: Claude API integration, conversation history tracking, streaming responses and context management. Streaming is marked as optional. The same reference recommends this sample for building AI assistants, rates it Intermediate, and lists it as best for the LLM (large language model) integration pattern.